When Tomás wrote tool definitions as plain dictionaries, he could add a caching marker to an entry by hand. His new desktop agent passes a Python object in `tools` instead, and he sees no dictionary to edit.

That object is the beta computer toolset (`computer_toolset_20260801`) from the Anthropic Python SDK: his class `MyDesktop` subclasses `BetaAbstractComputerToolset20260801`, forwards its keyword options to the base constructor, and becomes one `tools[]` entry. The constructor option `tool_configs` sets `cache_control` on that entry:

```py
with MyDesktop(
    backend,
    confirm=confirm,  # his approval callback
    tool_configs={"cache_control": {"type": "ephemeral"}},
) as desktop:
    runner = Anthropic().beta.messages.tool_runner(
        model="claude-sonnet-5-6",
        max_tokens=1024,
        tools=[desktop],
        messages=[{"role": "user", "content": "Open the calculator and compute 17 * 23."}],
    )
```

The similarly named `configs` option does a different job: it turns an individual tool off, as in `configs={"zoom": {"enabled": False}}`.